**Q: Our app queries the database inside loops all over the place. Can Claude Code clean that up?**

That pattern is the N+1 query problem, and Anthropic's article "Optimize code performance quickly" (October 6, 2025) uses it as an example. In that example, Claude Code scans the codebase for loops that trigger database queries and identifies the specific ORM (object-relational mapping) patterns causing N+1 problems. It implements eager loading or batch query solutions, measures the query reduction and response time improvements, and generates tests that prevent N+1 regressions. The article adds that Claude Code typically identifies further optimizations, such as adding composite indexes on frequently queried columns or implementing Redis caching for repeated queries.